After upgrading self-hosted Claude Managed Agents, a team may decide to return to the earlier release and find that it rejects the database, which the upgrade has migrated. The way forward is to give that release a database it accepts, namely a backup that it produced, and then start it. Doing so throws away all client writes made since the backup began. This procedure is called restoring a database backup.